To get a discount from your very first request, timing matters, because requests sent before acceptance never receive it afterward. If you already hold an Amazon Bedrock private offer, talk to your AWS or Anthropic account representative ahead of registering. If you're migrating from an existing Anthropic organization, finish signing up first and let acceptance follow. Both steps come from how private offers work on Claude Platform on AWS: discounts start at acceptance and aren't retroactive.